**Q: My understanding is that Descript's Claude plugin can take a raw podcast recording, strip out the chatter before the show starts, and add my own intro. Correct?**

Correct. The Descript plugin's edit-podcast-recording turns a raw podcast or interview into a finished episode. According to the Claude marketplace listing, it removes filler words, retakes, and pre-show chatter, and it adds your intro, outro, or music. Those added elements are described as the user's own. If the show is recorded on video, it also gets speaker cuts. Descript is a video and podcast editor directed from Claude, so you describe the cleanup you want, and you can open the project in the Descript editor afterward to finish by hand.